The Claude Academy course on giving Claude the right context covers three linked skills. It teaches how to supply Claude with the right files and search results, how to know what that material costs in tokens, and how to make it fit inside the context window, the limited space that holds what a request sends to Claude. Its lessons are built on the Messages API.